An analyst inherits a pricing model and wants to see, for every cell, both the calculation behind it and the number it currently produces. A single read of the file shows only one of the two.

Anthropic's xlsx skill, in the anthropics/skills repository, says that reading a model with the Python package openpyxl takes two `load_workbook` passes. With `data_only=True`, openpyxl yields the cached values, meaning the results stored in the file, with the formulas gone. The default load yields formula strings with no values. One pass cannot give both.

```python
formulas = load_workbook("model.xlsx")
values = load_workbook("model.xlsx", data_only=True)
```

The skill adds a warning about the second workbook. It has no formulas left, so saving it is destructive: every formula is permanently replaced with a literal. Edits meant to be saved belong on the workbook from the default load.